**Chaining workflows and non-parallelizable subtasks**

A chaining workflow is a Claude API pattern for splitting a large task into smaller, non-parallelizable subtasks. Non-parallelizable means that the steps run in sequence and build on each other, so they aren't carried out side by side. In a tool that generates marketing videos, for example, Claude first selects a topic, then researches that topic, and then writes a script, with each step following from the previous one.